**I keep noticing that I do the same chores over and over while working in Claude. If I set something up with the Make plugin, does it only run while my conversation is open?**

No, according to the Make plugin's listing in the Claude marketplace. The listing describes the plugin as a way to take recurring work that you spot in Claude and turn it into Make automations and AI Agents that "keep running in the cloud." Claude is where you notice the repeated task and build the automation, and the cloud is where that automation continues to run afterward.